`/branch` is the name Claude Code 2.1.77 gave to the former `/fork` command, and `/fork` still works as an alias. The release also let `/copy` take an optional index, so `/copy N` copies the Nth-latest assistant response. In addition, `claude plugin validate` was improved to check skill, agent and command frontmatter plus `hooks/hooks.json`, catching YAML parse errors and schema violations.